**Q: Concrete example of embeddings-only retrieval going wrong?**

The Claude Academy course "Claude with Amazon Bedrock" has one in its RAG (retrieval-augmented generation) example. The query was about the incident ID "INC-2023-Q4-011", and the two sections that should have come back were Cybersecurity and Software Engineering. Semantic search, which finds related content through embeddings, returned Cybersecurity and Financial Analysis. It got one of the two right, missed Software Engineering, and included Financial Analysis, which is unrelated to the incident. The miss happened because semantic search goes by meaning and not by exact text matches.